**Pull request description: add `revisePrompt` and `archiveAgent` to the setup tool (Claude Managed Agents, Java SDK)**

**Summary.** The setup tool can already create our Claude Managed Agents agent, the persistent object that holds the model, system prompt and tools. This change adds two maintenance actions, both through the beta namespace `client.beta().agents()`.

**Why the first action is not named `editVersion`.** The ticket asked for a way to correct the prompt inside the current version. The platform does not offer that: an agent object is immutable per version. Changing the agent by way of an update leaves us with a new version instead, and the name `revisePrompt` reflects this.

**How the prompt is replaced.** The new text goes into `.system(...)` on the `AgentUpdateParams` builder, alongside the version of the agent object we hold. The built params are the second argument of `update`, and the agent ID is the first.

```java
import com.anthropic.models.beta.agents.AgentUpdateParams;

var updatedAgent = client.beta().agents().update(agent.id(), AgentUpdateParams.builder()
    .version(agent.version())
    .system("You are a helpful coding agent. Always write tests.")
    .build());
```

**How archiving works.** No params builder is involved. `archive` needs only the agent ID, and one call completes the action.

```java
var archived = client.beta().agents().archive(agent.id());
System.out.println("Archived at: " + archived.archivedAt().orElseThrow());
```

**For reviewers.** An earlier commit concatenated `archived.archivedAt()` straight into the log line. That accessor yields an optional value rather than the time itself, so the final version unwraps it with `orElseThrow()`.